Halfway down a dense block of text, a clinician hits a response rate and cannot tell which study produced it or why it is there. Anthropic's clinical-trial-forecast skill, in the anthropics/life-sciences GitHub repository, has a report style guide with rules against this. A paragraph makes one point in 2–4 sentences and then stops. If it runs past five sentences or carries more than three numbers, it is split, or its numbers move into a table. Each section and each paragraph opens with a plain-language sentence saying what it establishes and why it matters, before any number appears. The evidence follows in complete sentences linked by words such as "because", "so" and "which means". The aim is that a reader never meets a number without knowing what trial it comes from and why it is being brought up.